A user of an AI application needs to find the templates on offer, understand what each one does, fill in its arguments naturally with the input validated, and see the underlying template itself. Those four needs match the key principles that the Model Context Protocol (MCP) gives for exposing prompts, its user-invoked instruction templates: easy discovery, clear descriptions, natural argument input with validation, and transparent display. Implementers choose the actual interface design themselves.